Kwame, a firmware developer, chooses his rarely updated lab desktop to run a task that needs tools installed there. Claude answers with "Claude is out of date on your device".

Claude Code Projects (public beta) runs each task as a thread, which is a cloud session unless you let Claude run it on your own computer. A computer picked for that job needs Claude Code v2.1.302 or later, and Kwame's lab machine has something older.

He updates Claude Code on that machine. If the Claude desktop app is what connects the folder, he updates the desktop app instead. With the newer version in place, he asks Claude to run the task again.